The librarian at a business school manages the institution's subscription to Oxford Economics. Faculty members have started asking whether they can reach those reports and forecasts from inside Claude, and she needs to know whom to approach. The Oxford Economics MCP connector is the Claude marketplace plugin that gives Claude access to Oxford Economics' research, reports, and economic data and forecasts. Its listing directs organisations to contact Oxford Economics about upgrading their account for MCP access, and it gives this address:

https://www.oxfordeconomics.com/ai-data-solutions/

Her next step is therefore to get in touch with Oxford Economics through that page and ask about upgrading the school's account. The upgrade is described at the level of the organisation's account, which is the account she looks after.